A physical therapist is sure that patients forgetting their home exercises is a problem worth a company. A friend asks what he can actually say about it beyond his conviction.

Anthropic's Founder's Playbook sets a bar for calling a startup problem "real and specific", which is the first of its three criteria for leaving the Idea stage, the research phase before building. To answer yes, the founder must be able to name four things:

- exactly who experiences the problem
- how often they encounter it
- how severely it affects them
- what they currently do about it

The therapist can treat these as four blanks to fill. If he knows which patients forget but cannot say how often, how badly it affects them, or what they do today to cope, then by the Playbook's standard he cannot yet answer yes.